**Q: My understanding is that a federation rule in the Claude API is archived with a POST to an `/archive` sub-path rather than with a DELETE. Do I have that right?**

You do. Archive Federation Rule is a **POST** request to the rule's path followed by `/archive`:

```
POST /v1/organizations/federation_rules/{federation_rule_id}/archive
```

Substitute the rule's ID for `{federation_rule_id}`. Federation issuers have a matching endpoint, **POST** `/v1/organizations/federation_issuers/{federation_issuer_id}/archive`.

Like the other Federation endpoints in the beta organization reference, the archive call requires an OAuth access token with the `org:admin` scope. Such a token is available from `ant auth login --scope org:admin` or from a workload identity federation rule, whereas an Admin API key is not accepted.